A product manager named Kwame asks Claude how his team's launch plan compares with competitors' recent releases. His Google integrations are turned on and Claude is running its multi-search investigation, yet the answer discusses only public web pages. The launch plan in his Google Docs never comes up.

Kwame is using Research, available on the paid Claude plans (Pro, Max, Team and Enterprise) with web search on. Research can draw on internal context such as Gmail, Google Calendar and Google Docs when they are connected. If Research and the Google integrations are both on and Claude is not pulling from internal documentation, he should steer it with a prompt of the form "Pull relevant context from [relevant internal knowledge source]."

He replaces the bracketed part with the place he means:

```
Pull relevant context from the launch plan in my Google Docs.
```